**Asking Claude to update instructions or the starting model**

To rewrite a Cowork project's standing instructions, or to set a different model for new threads, you can ask Claude. A model change also reaches the open threads that follow the project's model. With Auto mode off, nothing is saved until Claude has shown you the change and you have allowed it. The place to ask is the project's chat, available for this when an organization runs Claude Desktop with its own model provider and the project coordinator is on.